**Why does an agent that pauses to reason after each lookup cost more than one that plans once?**

Each pause is paid for on both sides of the bill. With interleaved thinking on Claude Platform, a model such as Claude Opus 5.6 can reason again after a tool returns, before its next call. Every such round is charged as output tokens when it's produced. It is then charged as input for the rest of that turn. Picture a turn that fetches a product record, thinks, fetches a supplier record, thinks again and answers. The reasoning after the product record counts as output first and as input afterward, until the turn ends. Include both charges when you estimate a task with many tool calls.